A language missing from the official code intelligence plugins can still get diagnostics and symbol navigation in Claude Code terminal sessions. You write your own plugin, and you then have two ways to put it to use: publishing it to a marketplace, or loading it with the `--plugin-dir` option. The plugin has to tell Claude Code which file extensions the language server handles and which command runs it, and that information goes in a file named `.lsp.json`.